The Console Admin API key that calls the beta Safety Cases API on Claude Platform remains a full admin credential. Besides listing, reading, and responding to Safety Cases, it does everything else that such a key does, and managing workspaces is one example. Across organizations it is more confined: it reaches only the Safety Cases of its own organization, and sitting under a parent organization doesn't extend that reach.